**Briefing: the fixed numbers and labels in `copyedit_section.md`**

*What it is.* Among the prompts of the Clinical Trial Forecast skill, in Anthropic's anthropics/life-sciences repository on GitHub, `copyedit_section.md` is the one that makes Claude a copy editor for one part of a report. It is a template whose role line reads:

```
You are the copy editor for one part of a {{report_kind}} on "{{indication}}" for {{asset}} (audience: {{audience}}).
```

The part's title arrives in `{{title}}` and its text in `{{section}}`. A style guide inserted at `{{style_guide}}` wins over any instruction in the prompt that conflicts with it. The goal is text that a specialist can finish in ten minutes and whose every number can be trusted.

*Sentences.* Each carries one idea in 12–22 words, in the active voice and without filler adverbs. An abbreviation is defined a single time, in place. Lists of facts, groundings or options become bullets of one full sentence each, and prose is kept for arguments that need it.

*Labels.* In a stage-by-stage narrative, the grounding bullets of each stage take four labels, once each, in the order **Anchored on**, **Model choice**, **Why not**, **Swing**. These replace *Data*, *Modeling choice*, *Alternatives considered* and *What it does to the forecast* respectively, and bullets that repeat a label are merged into one.

*Length.* The edit runs to 60–90% of the input and may not exceed it. Hard ceilings also apply by part: 900 words for a Summary, 2,500 for the appendix, 3,000 for a chapter, and 3,500 including tables for the narrative body titled "How the forecast is built".